The database behind self-hosted Claude Managed Agents can be upgraded, with no backup taken, by an operator who only meant to change a setting on Kubernetes. It can happen when the chart comes from a newer archive and the values set neither `image.tag` nor `image.reference`, because the chart then deploys the image of its own release. To change settings alone, go to the top directory of the installed release's archive, supply your current values files and `--set` values, and run:

```bash
helm upgrade cma-server kubernetes/server/chart --namespace cma-server --wait
```